**Serving old and new clients from one MCP Registry listing**

An operations lead has moved his analytics Model Context Protocol (MCP) server to Streamable HTTP, but several long-standing customers still connect over SSE. His workaround is to publish two separate listings, one for each group.

One listing is enough. The MCP Registry, currently in preview, lets a remote server support both transports simultaneously at different URLs. He puts two entries in the `remotes` array of `server.json`, each with its own `type` and `url`:

```json
"remotes": [
  {
    "type": "streamable-http",
    "url": "https://analytics.example.com/mcp"
  },
  {
    "type": "sse",
    "url": "https://analytics.example.com/sse"
  }
]
```

His case is the one that justifies the second entry. SSE is deprecated and should be published only to support existing clients, while Streamable HTTP is the transport that remote servers should use.